**`Configuration error in ~/.claude.json` in Claude Code**

`Configuration error in <path>` is reported when Claude Code can't parse `~/.claude.json`, the file with your account details, MCP servers, and per-project state. The JSON parser's message follows the path:

```text
Configuration error in /home/user/.claude.json: <JSON parser's message>
```

By default, a non-interactive start such as `claude -p` exits with code 1. On v2.1.348 or later, setting `CLAUDE_CODE_RESTORE_CONFIG_FROM_BACKUP` lets `claude -p` restore a backup and keep running.